Only a hash passes through the browser at the start of a Claude login, while the original secret stays stored with the user's session until the back end redeems the authorization code. Splitting the value this way is mandatory in the Sign in with Claude beta on Claude Platform: the authorization URL holds the hash, known as the code challenge, and the code exchange in Step 3 delivers the code verifier. The mechanism is PKCE, short for Proof Key for Code Exchange, used with `S256`.